One Rust service at a weather-data company writes forecast summaries for clients. Some clients want it run through their AWS setup, others through Google Cloud or Microsoft. The developer is bracing to write a separate HTTP client for each cloud and wonders how credentials will work.

A single library covers this. The Claude Rust SDK, launched in public beta on December 16, 2026, works with the Claude API and also with these platforms:

- Amazon Bedrock
- Claude Platform on AWS
- Claude Models on Google Cloud, both Anthropic managed and Google managed
- Microsoft Foundry

For authentication, the SDK accepts an API key, Workload Identity Federation, or an `ant` CLI profile. It installs with `cargo add anthropic`. Before version 1.0, a minor release of the SDK can contain breaking changes.